Does a Mythos model drop thinking from previous turns unless told otherwise? No. Every Mythos model keeps all prior thinking by default, as does every Fable model, and so do Claude Haiku 5.5 and later. Claude Haiku 4.5 and earlier behave differently, retaining thinking just for the turn in progress. Each of these is the default for a Claude API request that omits `clear_thinking_20251015`, the thinking block clearing strategy of context editing (beta).